**How retried MCP webhooks stay acceptable to the receiver**

When an MCP server retries a webhook delivery, it cannot resend the earlier timestamp and signature. SEP-3415, the MCP Events extension created 2026-10-05, requires new values for both on every attempt. The reason lies on the receiving side, where endpoints are advised (SHOULD) to refuse deliveries older than 5 minutes, so a late retry with the original time would be rejected as stale. The age is measured from the Unix-seconds value in the `webhook-timestamp` header, which is also one of the signature's inputs.